A DevOps engineer needs to know exactly how an AI agent's outbound traffic is controlled, and whether he can add his own rules to it. In Claude Code's sandboxed bash tool, which Anthropic described on October 8, 2025, network isolation works through a single route: internet access is allowed only through a unix domain socket connected to a proxy server that runs outside the sandbox. That proxy restricts the domains a process can connect to, and it handles user confirmation when a new domain is requested. Users can allow or disallow specific domains. For further-increased security, Anthropic also supports customizing the proxy to enforce arbitrary rules on outgoing traffic, which is where the engineer's own rules would go.